Forced tool use, meaning a tool choice of `any` or `tool`, returns errors on Claude Sonnet 5.6. Messages API requests to this model should use `auto` or `none` for tool choice, and code that depended on `any` or `tool` needs an alternative approach. The change affects migrations from six models: Claude Sonnet 5, Claude Sonnet 4.6, Claude Sonnet 4.5, Claude Sonnet 4, Claude Haiku 5.5 and Claude Haiku 4.5.